The Approval Workflow Pattern in the Zoom Team Chat skill (`build-zoom-team-chat-app`) has five stages: `Request → Send card with buttons → User clicks → Update status → Notify`. A request comes in, a message card containing buttons is sent, and a user clicks one of them. The status is then updated and a notification follows. The skill, which belongs to the Zoom plugin for Claude, lists this among its architecture patterns next to the chatbot lifecycle and the LLM integration pattern.